While a turn on a Claude API message thread (beta) is paused, the API refuses any new `user` message. The way forward is a continue request that points `previous_message_id` at the paused response and sends `"messages": []`. Should it come back with a 404, start over with a create request holding the entire conversation, and keep the paused response in it. This procedure is for responses ending in `stop_reason: "pause_turn"`, and requests that enable the Resumable Messages beta follow different steps.